**Storage destinations** in the Claude Console is where you return to an Enterprise Frontier Safeguards (beta) storage test after closing the **Connect storage** dialog: click **Finish setup**, then **Test setup**. With the dialog still open, **Test again** reruns the test after a fix. A test that keeps failing goes to your Anthropic account team. **Finish setup** retains the AWS account and Amazon S3 bucket name you entered, so a new bucket name means beginning again with **Connect storage**.